**Questions and answers before adding the Adaption plugin to Claude**

*How does Claude get access to an Adaption account?*
Through OAuth sign-in. The user logs in with their own Adaption account and chooses the organization that Claude can access.

*Does someone have to supply an API key?*
No. The Adaption plugin does not need one.

*Is an existing dataset required?*
Not for Invent, the plugin's feature for producing synthetic datasets. Invent works from a description written in natural language and needs no seed data, that is, no starting examples. The plugin's Claude marketplace listing illustrates it with the prompt "Generate 1,000 customer service examples with Invent".

*What fine-tuning work does the plugin support?*
Three activities. Users can look through the base models that are available, a base model being the starting point for further training. They can get hyperparameters, or training settings, recommended for a given dataset. They can also launch AutoScientist training runs, as the training jobs are called, and monitor how those runs progress.

*What do requests look like?*
They are ordinary sentences. Besides the Invent prompt, the marketplace listing offers these examples:

- "List my Adaption datasets"
- "Import this Hugging Face dataset and adapt it for fine-tuning"
- "Start fine-tuning on my adapted dataset and pick a suitable base model"

The last of these leaves the choice of base model to Claude and starts training on a dataset that has already been adapted.